**Thirty days, unless the organization qualifies for zero**

Some Claude models can be used only with 30-day data retention, and that holds wherever they are offered: the Claude API, Claude Platform on AWS, Amazon Bedrock or Google Cloud's Agent Platform. An organization avoids it only by qualifying to use the model with zero data retention. The rule reaches Claude Mythos 5, 5.1 and 5.2, Claude Fable 5, 5.1 and 5.2, and Claude Opus 5.6. Anthropic calls these seven models Covered Models.